**Tracing the "start a new session" error ending**

An error in Claude Desktop on 3P that closes with `If other sessions work and this one keeps failing, start a new session.` can mean the LLM gateway refused all requests for a single message. At the gateway you would see the original and two follow-ups, the last with `thinking` and `redacted_thinking` blocks absent from `messages`; a refusal later in the conversation can add another pair. These are the repeated requests that Claude Desktop 18.19841.1 or later can send after a `400` or `422` with only the gateway's text.